Separate system prompts or tool sets per model do not always break preserved thinking on the Claude API. If the reading model is unable to read the other model's thinking blocks, those blocks never reach the prefix check, the test that earlier conversation content is unchanged. The arrangement also passes in the situation observed with Claude Opus 5, where the other model's blocks lack what the check relies on: a conversation record in the block's `signature`.